**Q: An MCP app widget is just an iframe, so I can load scripts and assets from outside like on any web page, right?**

That belief is mistaken. The `build-mcp-app` skill in the `mcp-server-dev` plugin (anthropics/claude-plugins-official) explains that the iframe holding an MCP app widget, the interactive HTML shown inline in chat, runs under two layers of restriction: an HTML `sandbox` attribute and a restrictive Content-Security-Policy (CSP). The practical effect is that almost nothing external is allowed, so widgets should be self-contained. For example, the skill's `apps-sdk-messages.md` reference says to inline styles in a `<style>` tag, use system fonts, and route API requests through `app.callServerTool()`.